**Turn one had no server-side `fallbacks`; I added them on turn three and the API answered 400. Can't options change during a message thread?**

Some can't. A message thread (the Messages API beta that stores a conversation server-side, header `message-threads-2026-08-12`) has fixed fields, and a request that departs from them returns a 400 with `error_code` `thread_fingerprint_mismatch`. On the Claude API, `fallbacks` must appear on every request of a thread or on none: its value may change, but adding or dropping it triggers this error. A top-level `cache_control` is a fixed field too.

There are two fixes. Keep the fixed fields the same on every request of the thread, or start a new thread by sending the full conversation with the settings you want and `"thread": {"type": "create"}`.